A beekeeping-supply shop answers customer questions with a Go service on Google-operated Vertex AI, and the owner asks for a step-by-step plan to move it to Claude Models on Google Cloud (Anthropic managed).

One check precedes the work: data-location needs, because Vertex AI's regional and multi-region endpoints have no counterpart and the location stays `global`. The plan then runs in this order:

1. Complete the first-time setup: a Marketplace subscription, two services to enable, and an Anthropic organization.
2. Grant `roles/claude.user` to the identity that makes calls.
3. Replace the `vertex` client with the beta `googlecloud` client.
4. Set `ANTHROPIC_GOOGLE_CLOUD_PROJECT` and `ANTHROPIC_GOOGLE_CLOUD_WORKSPACE_ID` (the workspace ID starts with `wrkspc_`).
5. In older model IDs, change the `@` before the date to a hyphen.

```go
import "github.com/anthropics/anthropic-sdk-go/v2/googlecloud"

client, err := googlecloud.NewClient(ctx, googlecloud.ClientConfig{})
```